Halfway through a workspace migration, an intern at a sports-recap generator archived the old workspace. A scheduled job is still trying to renew tokens for the clubs whose requests ran there.

That job must stop at once. The clubs pay through Linked billing, in beta on the Claude API, and the archived workspace was the OAuth app's default workspace, which runs requests made with customers' own access tokens. Archiving revoked those tokens. For a customer with a refresh token, the result of a refresh depends on timing:

- Before a new default workspace is chosen, the refresh gets `invalid_grant`.
- After one is chosen, the refresh ends the customer's connection.

With the job paused, an admin chooses a new default workspace on the **Client authentication** tab in the Claude Console. Each customer who had a refresh token then links again.